Customers who see only initials for a Linked billing (beta) OAuth app on Claude Platform are looking at an app with no logo. To replace the initials, upload a JPEG or PNG image that is square, no larger than 2 MB, and between 256 and 2,048 pixels on each side. The upload saves at once. The homepage is different: it needs **Save changes** after being typed into the app's **Appearance** tab in the Claude Console.